The Model Hardware Standard, or MHS, is a shared specification for AI agents to safely operate physical devices. The devices it addresses are lab and manufacturing equipment, and Anthropic gives microscopes, liquid handlers and robotic arms as examples. Anthropic announced MHS in the Claude changelog on Aug 27, 2026, as a research preview labeled Beta, with access granted by application.